Two apps at a small tutoring company need evals. The Claude-powered essay-feedback tool has never been tested systematically, while the maths-hint bot has a scoring script that a contractor left behind.

The Claude API skill treats them differently. For the essay tool, which has no runner (the script that executes and grades test cases), the starting point is `shared/evals/report/runner-scaffold.mjs`. The developer copies it into the repo and fills in three functions: `loadCases`, `runCase` and `gradeCase`.

The maths bot keeps its existing script. Before the hillclimb loop of repeated improvement rounds begins, though, that script needs checking against the scaffold's properties: `--variant`, `--model`, `--reps` and `--timeout-s` flags, rep-aware filenames with resume, frozen-pairwise-reference handling, a read-only `_state.json`, jittered backoff, a per-case wall-clock ceiling, a served-model assertion, a harness-integrity gate and a failure sidecar.